**Q: Our infra team won't have the identity provider ready until next week. Do I have to wait to create the Linked billing app?**

You can create it today. While you create a Linked billing OAuth app (beta) in the Claude Console, a dialog box asks for client authentication, and you can click **Skip for now**. The **API authentication** screen follows, and **Skip for now** works there too. The Console then creates the app. Skipping only postpones the work: the settings from both screens still have to be filled in later. Until they are, the app's page shows a warning about what to set up next, which your infra team can follow when it's ready.